The team behind an invoicing app keeps its assistant's name, model choice and instructions scattered across several Java constants, and wants them in one reusable definition. In Claude Managed Agents (under `client.beta()` in the Java SDK), that definition is the agent object, which holds the model, system prompt and tools. Build it with `AgentCreateParams.builder()` from the package `com.anthropic.models.beta.agents`:

```java
import com.anthropic.models.beta.agents.AgentCreateParams;
import com.anthropic.models.beta.agents.BetaManagedAgentsAgentToolset20260401Params;
import com.anthropic.models.beta.agents.BetaManagedAgentsModel;
import com.anthropic.models.beta.agents.BetaManagedAgentsWebFetchToolConfigParams;
import com.anthropic.models.beta.agents.BetaManagedAgentsWebSearchToolConfigParams;

var agent = client.beta().agents().create(AgentCreateParams.builder()
    .name("Coding Assistant")
    .model(BetaManagedAgentsModel.of("claude-opus-5-6"))
    .system("You are a helpful coding assistant.")
    .addTool(BetaManagedAgentsAgentToolset20260401Params.builder()
        .addConfig(BetaManagedAgentsWebFetchToolConfigParams.builder().enabled(false).build())
        .addConfig(BetaManagedAgentsWebSearchToolConfigParams.builder().enabled(false).build())
        .build())
    .build());
```

`.name(...)` labels the agent, `.model(...)` wraps the model ID in `BetaManagedAgentsModel.of`, `.system(...)` sets the system prompt, and `.addTool(...)` attaches tools, here the agent toolset with both web tools off. All four come before `.build()`. The resulting agent is versioned and can be referenced by many sessions.